Group 10, "Commercial rates", of the interview in the Claude for Manufacturing `onboarding` skill captures four commercially sensitive items: labor rate, burden rate, margin rules and downtime cost per hour. It asks for the actual values, not a pointer to whoever holds them. Before asking, Claude checks the four `MFG_*` environment variables by name without printing them. Any variable that is set is recorded as "set in environment", and the matching question is skipped.